**The `anthropic-workspace-id` header in C#**

The header `anthropic-workspace-id` is where a Claude API request states its workspace ID. For users of the Anthropic C# SDK, setting it is necessary under one condition: the API key is a personal key or a service account key that is scoped to the organization. The C# SDK provides a per-request option for selecting the workspace.